Pulling one day of an organization's artifact statistics from the command line takes a single curl request. Put an API key that has the `read:analytics` scope in the `ANTHROPIC_API_KEY` environment variable, choose a UTC day in YYYY-MM-DD format (here September 1, 2026), and run:

```bash
curl -G https://api.anthropic.com/v1/organizations/analytics/artifacts -H 'anthropic-version: 2026-10-21' -H "Authorization: Bearer $ANTHROPIC_API_KEY" -d 'date=2026-09-01'
```

This is the curl pattern for the Claude API's Get Artifact Activity endpoint, which answers with artifact-creation counts broken out by artifact type and shared status.